**A replayed or expired grant arrives: what does the server return?**

Say your authorization server receives a JWT for a Claude Managed Agents agent whose `jti` it has already accepted, or whose `exp` has passed. No access token goes out, because a workload authorization grant (a beta feature you request access to) earns one only by passing all of its checks. The failure is reported in the ordinary OAuth way, as a standard error. Two examples of such error codes are `invalid_grant` and `invalid_scope`.